**Q: My Python code looks for `uploaded.file_id` after a Claude Files API upload. A reviewer says that's the wrong attribute. Which is it?**

The reviewer is right: read the `id` attribute of the returned object. That value is what later Messages requests take as `file_id`. In the Python SDK, the upload call is `client.files.upload`, and its `file` argument is a tuple of three items: the filename, the file opened in binary read mode (`"rb"`), and the MIME type.

```python
uploaded = client.files.upload(
    file=("document.pdf", open("/path/to/document.pdf", "rb"), "application/pdf"),
)
file_id = uploaded.id
print(file_id)
```

The printed ID looks like `file_011CNha8iCJcU1wXNR6q4V8w`. Store it on your server and reuse it instead of uploading the PDF again.